In a drag-and-drop workflow builder, an operations analyst at a garden-center chain chains several web calls to review staff Claude budgets. She filled in the version header on the first step only, and when a later step fails she is unsure what to send to support. The Spend Limits API for Claude Enterprise wants the `anthropic-version` header on every request, so each step needs it alongside the Enterprise Admin API key in `x-api-key`. The SDK and the `ant` CLI send the version header automatically, but hand-built calls like hers must add it. Errors come back in the standard Claude API error shape, and the response body contains a `request_id`. Her workflow should save that value from a failed step, because it is what to quote when contacting support.